**Immersive context constraints in the Zoom Layers API**

The immersive rendering context of the Zoom Layers API, the view behind Team and Presentation modes, comes with three constraints in the Zoom plugin's reference (anthropics/knowledge-work-plugins). Only a meeting host can set the rendering context to immersive. Just one immersive context can exist at a time, and a second attempt fails with an error. To transition the other participants, the host has to use `sendAppInvitationToAllParticipants`.

```javascript
await zoomSdk.runRenderingContext({ view: 'immersive', defaultCutout: 'person' });
```